**Specialists rostered by ID next to `self`**

Specialist agents are separately created agents, each built for one skill, that a lead delegates to in a Claude Managed Agents (beta) multiagent session. Every specialist gets its own model, a narrow `system` prompt and only the tools it needs. The lead lists them by ID in its roster alongside `{"type": "self"}`, the entry for copies of the lead. In the Python value below, `reviewer` and `test_writer` are agents returned by earlier `client.beta.agents.create` calls, for example on `claude-sonnet-5-6`.

```python
multiagent = {"type": "multiagent_20261001",
              "subagents": {"type": "enabled",
                            "predefined_agents": [reviewer.id, test_writer.id, {"type": "self"}]},
              "workflows": {"type": "enabled"}}
```